A running MCP Task holds its thread in the `running` status. In Claude Managed Agents (beta), an MCP Task is a call that an MCP server runs past the usual MCP tool time limit, in a session with async tools, and it can stay open for up to 24 hours. Because the thread stays `running` for the whole duration, runtime accrues while the task runs.